Zero is a valid value for `max_tokens` on the Claude API, and its purpose is to pre-warm the prompt cache. Such a request runs prefill (the processing of the input prompt), stores the prefix up to the `cache_control` breakpoint, and comes back at once without generating a reply. Applications send it at startup or on an interval so that the first real request avoids cache-miss latency. Output tokens billed are zero, but the call is not free: the normal cache-write charge applies and appears in `cache_creation_input_tokens`.